It is late October, and Tomasz is staring at an empty document. He builds SDK tooling and volunteered to draft his Model Context Protocol (MCP) working group's report for the quarter. His first attempt was a list of merged pull requests, which felt incomplete.

An MCP working group's quarterly update has five required topics:

- progress against deliverables
- blocked items and escalations
- membership changes
- upcoming priorities
- resource needs

Tomasz's pull request list addresses only the first topic, so he adds four more headings. The stalled design question goes under blocked items, the two newly added members go under membership changes, and the shortage of reviewers goes under resource needs. The project's Core Maintainers may take the update up at their meeting, although they are not obliged to do so.